Showing a longer trend than a single year of revenue against the economy requires older figures, and past board decks can supply them. After Claude Cowork has built a 2025 comparison, the user can mention earlier decks, such as 2023 and 2024 decks kept in an archive folder, in a follow-up message. Claude reads them and extends the chart into a multi-year trend.